Preserved thinking lets a Claude model read the thinking blocks of only some other models, so a planned model switch calls for checks. First, look up the specific pair to see if the destination reads the origin's blocks, since moving to a more capable model can still drop the reasoning. Second, review the thinking setting in the Claude API request. A thinking type that the destination model doesn't accept produces a 400 error.